A logistics company runs a shipment-tracking assistant in pods on Azure Kubernetes Service (AKS). The Azure side is finished, and the pods can obtain tokens from Microsoft Entra ID. The developer now wonders how to make Anthropic trust those tokens so the pods can call the Claude API.

The missing piece is the Anthropic half of Workload Identity Federation, which trades an Entra-issued JWT for a short-lived Anthropic access token. In the Claude Console, the developer opens the Workload identity page at `platform.claude.com/keys/workload-identity`, clicks **Connect workload**, and picks the **Microsoft Entra** tile.

The wizard produces three resources: a federation issuer representing the Entra tenant, a service account, and a federation rule that matches the token's claims. A team that scripts its setup can send identical values to the Admin API and skip the wizard.